A yoga studio manager keeps two lists: members who have gone quiet and people who left altogether. Should both groups get the same messages?

The email-sequence skill in Anthropic's Marketing plugin has two separate templates she can consider. Re-engagement is 3-4 emails over 10-14 days. It starts with "We miss you" and a compelling reason to return, then a value reminder highlighting what they are missing, an incentive or exclusive offer, and a last chance with a clear deadline.

Win-back runs longer, with 3-5 emails over 30 days. It opens with a friendly check-in asking what went wrong, then shows what is new since they left and makes a special offer or incentive to return. A feedback request follows, even if they do not come back, and the series closes with a final goodbye that leaves the door open. Both templates are starting frameworks to adapt.